A food bank's volunteer-roster agent submits shifts to an older scheduling service that expects its key as a form field. The coordinator added the key in the Console for Claude Managed Agents. The service replies that authentication failed, though the same key works when tested by hand.

Environment-variable vault credentials created in the Console are header-only by default. The API differs: omitting `injection_location` there enables both header and body. The sandbox holds an opaque placeholder, and with body substitution off, a placeholder in a form or JSON field passes through literally. The service rejects that string with its own authentication error.

There are two fixes. Tick body injection in the Console form, or `POST` the credential with:

```json
{ "injection_location": { "body": true } }
```

Updates merge per field, so header substitution stays on, and a running session gets the change on its next operation.